A `pause_turn` stop reason on a Message Batch result signals a turn that Claude did not complete. To continue, submit the paused assistant content in a follow-up request, exactly as the `pause_turn` continuation pattern shows. That follow-up can go through the Message Batches API again or through the synchronous Messages API. One exception applies: when the request enabled Resumable Messages, which are in beta, continue the turn in a later batch and send its resumption token along with the paused content.